**Bare-name allow rules such as `Edit`**

A bare-name allow rule in the Claude Agent SDK is an entry made of only a tool name, such as `Edit`, in `allowed_tools` (Python) or `allowedTools` (TypeScript). It auto-approves most calls to that tool, though not all of them. Exceptions include `Edit` and `Write` calls on protected paths in a local session, and the actions that no permission mode auto-approves.

```typescript
const options = {
  allowedTools: ["Edit"]
};
```